**Case study: a spreadsheet copilot picks between two cut rules**

A small team runs a spreadsheet copilot on Claude Platform on AWS. Sessions grow long, so they adopted keep-tail compaction, a Messages API beta enabled with `compact-2026-09-04`. The application summarizes early messages and resends the later ones untouched after the summary block.

Model choice came first. Claude Platform on AWS lists 14 models for the feature, drawn from the Fable, Opus, Sonnet and Haiku families. That is the Claude API's list without Claude Mythos 5.2, Mythos 5.1, Mythos 5 and Mythos Preview, so the team ruled out Mythos for compacting sessions.

The cut came second. The copilot sends thinking blocks back, and the team designed for a model with preserved thinking. In that setup, thinking in the kept turns remains valid only while the conditions for kept thinking hold, and the cut position is governed by one of them. Two rules were on the table.

*Rule A, cut between turns.* The summarized part finishes on an assistant reply, and the kept part opens with the `user` message after it. With one `user` message and one reply per turn, keeping two turns means splitting four messages from the end.

*Rule B, cut at an earlier request.* The application takes the `messages` of a request it already made, compacts precisely those, and keeps all later additions to the history.

Both rules meet the condition on cut position, and neither one replaces the other conditions. The team chose Rule B because their client already records each request's `messages`. They also kept a separate check that every tool call sits on the same side of the cut as its result, since the API rejects a compaction request that ends in an `assistant` tool call with no result.